Where does the content Claude generated for an artifact end up when a session is retrieved through Anthropic's Compliance API? The user's request arrives as `text` blocks, and the assistant's reply is limited to text output. The artifact content itself, in transcripts of both local (on-machine) and remote (cloud) sessions, is located inside the tool-call inputs.